**When the list stops at 100 people**

Tom administers Claude for a 400-person office, and his director wants each employee's usage. On the **Analytics** page of the Claude government organization admin portal, the **Top users** table names 100 people and then shows a note saying how many more are not listed. The top users CSV file stops at the same 100.

That cap belongs to **Top users**, which lists up to 100 users individually, chosen by most tokens in the window. For a complete list, Tom should use the **Breakdown** tab, which is in beta. When it is grouped by **Member**, it lists every member with usage.

He selects **Breakdown** under **Usage > Analytics**, picks a range of up to 31 days with **First day** and **Last day**, sets **Group by** to **Member**, and clicks **Apply**. The Analytics API can also list more than the top 100 users.